**Self-test: interpreting thinking entries (Claude API, preserved thinking)**

Every request below sends the beta header `thinking-binding-controls-2026-08-01`, so responses from thinking models include `input_transformations`. The prefix check is the test that content before a thinking block is unchanged.

1. A three-turn `claude-opus-5-6` session uses adaptive thinking and `prefix_mismatch_behavior: "drop_block"`. A `system` prompt is added on request three only. What do the responses report?
2. What does `thinking_dropped` with `prefix_binding_mismatch` mean?
3. After a model switch, an entry has reason `model_binding_mismatch`. Should you trim the history?
4. What produces `organization_binding_mismatch`?
5. A stream had a mid-stream fallback. Which event holds the array to use?
6. An entry has a `reason` your parser has never seen. What should the code do?

**Answers**

1. The first two responses have no entries. The third has `thinking_dropped` with `prefix_binding_mismatch` for `messages.1.content.0` and `messages.3.content.0`, or fewer if `claude-opus-5-6` skipped thinking on a turn. With `"error"` set instead, request three gets the 400 error.
2. What precedes the block is no longer what the block recorded, so it was dropped. Find what your code changed.
3. No. The current model can't read blocks from the model that produced them. Keep sending the whole conversation.
4. A different account produced the block, and the API dropped it for that reason.
5. The final `message_delta` event. Without a fallback, read the array from the `message` in the `message_start` event.
6. Ignore the entry, and do the same for an unfamiliar `type`. Among the documented reasons, `prefix_binding_mismatch` alone is the developer's to fix; the reasons in questions 3 and 4 are not.